Out of curiosity about how often her team trial-runs its plugin collection, Leila, a Claude Enterprise administrator, looks through the Compliance API activity feed for those checks. She finds no entries, although a colleague ran several that morning.

Nothing is broken. The colleague used Validate Plugin Marketplace Repository, `POST /v1/organizations/plugin_marketplaces/validate_repository`, which tests whether a plugin marketplace in a public GitHub repository would synchronize into claude.ai. Calls to this endpoint record nothing on the Compliance API activity feed. The report that it returns is not a stored object either, so its contents cannot be retrieved afterwards. If Leila wants a count or a history, whoever makes the calls has to save the responses.

The endpoint is part of the Plugins API, which only Claude Enterprise organizations can use. It is unavailable to Claude Platform (Claude Console) organizations and to organizations with HIPAA readiness enabled.